`$CLAUDE_EFFORT` is an environment variable that carries the active effort level of Claude Code, Anthropic's terminal coding tool. Since version 2.1.133, hooks receive it, and commands run through the Bash tool can read it as well. Hooks also get the same information in their JSON input, in a field named `effort.level`.

```
effort.level      (hook JSON input field)
$CLAUDE_EFFORT    (environment variable)
```